Saying "Hello, Claude" to `Model.ClaudeOpus5_6` from C#, with `MaxTokens` at 1024 and the reply delivered whole, takes one parameters object and one awaited call in the Anthropic C# SDK. The greeting is wrapped in a `UserMessageParam`, the file needs `using Anthropic;` and `using Anthropic.Models.Messages;`, and `client` is an `AnthropicClient`.

```csharp
MessageCreateParams parameters = new()
{
    MaxTokens = 1024,
    Messages = [new UserMessageParam { Content = "Hello, Claude" }],
    Model = Model.ClaudeOpus5_6,
};

var message = await client.Messages.Create(parameters);
```

The method that sends this non-streaming request to the Claude API is `client.Messages.Create`.